# How to Start a Session with `/law-student:cold-call-prep`

The cold-call-prep skill belongs to the Law Student plugin in Anthropic's anthropics/claude-for-legal repository on GitHub. It readies you for being questioned in class by forecasting your professor's likely questions, drilling you Socratically, and marking where you are shaky so you can re-read those parts first.

**1. Invoke it.** Run `/law-student:cold-call-prep` with one argument. The skill's argument hint shows the three options:

```
[case name, or paste case text, or path to reading]
```

The skill is also meant for requests such as "prep for class tomorrow", "cold call [case]" or "what might [professor] ask on", and for times when you point at assigned reading.

**2. Give it text if you can.** With case text or casebook excerpts, Claude is instructed to predict confidently from the actual words. With a case name alone, Claude works from what it knows about the case, marks `[UNCERTAIN]` on any question that depends on details it is unsure of, and strongly recommends that you paste the case or casebook treatment first.

**3. Know what it already loads.** Your class list, professors and learning style come from this file:

```
~/.claude/plugins/config/claude-for-legal/law-student/CLAUDE.md
```

That profile is combined with whatever you supply, whether a case name, case text, casebook pages or a reading list.

**4. Expect four things to be pinned down first.** Step 1 of the skill establishes the case name and citation, the professor, the class or subject area, and the place of the case in the syllabus. The professor matters because tone and focus vary from one to another. Syllabus position tells Claude whether this is, for example, the first case on the topic, a narrowing case or a counterexample.